A science teacher wants a moving backdrop for an open evening: thousands of dots drifting across a screen, produced by code rather than drawn by hand, with settings she can adjust until it looks right. Her request matches the algorithmic-art skill in Anthropic's anthropics/skills GitHub repository, found at `skills/algorithmic-art/SKILL.md`. A skill is a folder of instructions, scripts and resources that Claude loads dynamically for specialized tasks.

This one is for creating algorithmic art with p5.js, using seeded randomness and interactive parameter exploration. Its description names the situations that call for it: "Use this when users request creating art using code, generative art, algorithmic art, flow fields, or particle systems." Drifting dots made by code are a particle system, so the teacher's request falls within that list.